A kitchen spill blurred the bottom third of the ingredient list on Agnieszka's family dumpling card. She is a florist, not a food historian, and she has been guessing at what the lost lines said.

Web Search lets Claude look online for the missing pieces. Agnieszka uploads a photo of the card, enables Web Search and states plainly that she wants an online search: "The ingredient list is water-damaged. Search the web for traditional recipes and intelligently fill gaps based on what's visible and authentic preparation methods." The same method applies to missing steps. If she has the new Claude experience, she will find no web search toggle to enable; there, Claude searches the web when it helps.